**How to prepare a Windows device for the Claude Desktop virtual machine**

These steps are for administrators rolling out Claude Desktop for Claude for Government. They cover part of what a device needs to start the virtual machine used by Cowork (the agentic workspace in Claude Desktop) and by Advanced file analysis in Chat. Complete them on every device before rollout.

1. Turn on hardware virtualization in the device's firmware. On x64 devices the technology is Intel VT-x or AMD-V.
2. Enable the optional Windows feature **Virtual Machine Platform**, whose feature name is `VirtualMachinePlatform`. One way is to run this command from an elevated PowerShell session:

```powershell
Enable-WindowsOptionalFeature -Online -FeatureName VirtualMachinePlatform -All -NoRestart
```

3. Restart the device. The feature takes effect only after the restart.
4. Run the Cowork readiness check, which verifies most of the virtualization requirements on a device. It installs nothing and needs no sign-in. Run it as an administrator, because that lets it read the service logon right, one of the policy settings that the virtual machine depends on.

Step 2 should not be left for users to finish on their own. If the feature is missing, anyone who has Cowork or Advanced file analysis in Chat sees a card titled **Additional setup needed**. The card offers an **Enable** button, but that button asks Windows to run PowerShell as an administrator, and a standard user has no way to approve the request.

The readiness check covers most of the requirements rather than all of them, so keep comparing your device policies against the full list of Cowork virtualization requirements after it passes.